**Saving the plugin Claude assembles**

*Claude finished building my plugin and there's a file card in the chat. I figured it gets added to my account automatically, but it isn't in my plugins list. What did I miss?*

There's one more step: select **Save plugin** on that file card. In the **Create with Claude** flow in claude.ai and the Claude desktop app, Claude writes the skills and commands, includes the connectors you chose, and assembles everything as a `.plugin` file, which appears as the card in your conversation. Selecting **Save plugin** is what adds it to your account. Once saved, it's listed on the your plugins page at claude.ai/customize/plugins/yours.